Evaluation season is coming, and Aisha, who manages six engineers, would like to write her assessments in Claude. She wants to check that the connection has tools for more than reading old material, since she also has drafts to save and finished work to hand in.

The Lattice plugin for Claude lists eight tools with reviews in their names:

- `get-draft-reviews`
- `submit-review`
- `find-reviews`
- `get-review-cycles`
- `get-review-context-for-reviewee`
- `get-review-packet-for-reviewee`
- `save-draft-review`
- `validate-draft-review`

Three of the names refer to drafts, two refer to a reviewee (the person being reviewed), and the others refer to review cycles, finding reviews and submitting one. The marketplace listing gives the names without further description. Its overall claim is that Lattice MCP, which connects performance-management context into Claude, lets managers draft stronger reviews without leaving the conversation.